**Compaction in the background, and what it pairs with**

Compaction in the background is a way of running the Claude API's on-demand compaction loop (beta, header `compact-2026-09-04`) so that the conversation continues while Claude writes the summary. Its companion, compaction that keeps recent turns, leaves the last turns word for word. An application can adopt one of them or both at once. For applications that send thinking blocks back to the API and use either variant, the guidance titled "Compaction and preserved thinking" also applies.